A contractor on a company laptop also has a login for a client's Claude organization. The endpoint admin wants to be sure that using it can't pull the laptop away from the settings IT pushed.

It can. On Claude Desktop 2.37337.0 or later, a user who signs in to any organization that uses the Enterprise Admin Console can move a device off a managed profile. To keep the laptop on the company's Claude Desktop on 3P (third-party provider) configuration, the admin sets `deploymentMode` to `3p` in the profile. Devices before 4.16336.0 also need `disableDeploymentModeChooser`.

To allow only the company's organization, the admin sets `forceLoginOrgUUID`, which can be used alongside the console. Whatever the method, the main configuration should be delivered one way per device.